**Preferred browser** is the user setting that decides which browser Claude opens first when an organization has both turned on. Its options are **Built-in browser** and **Chrome (Claude in Chrome)**. The setting is under **Where Claude works** in **Settings > Capabilities**. If that heading is missing, it's under **Tasks** in **Settings > General**. In the legacy layout, where the message box shows **Chat** and **Cowork**, it's in **Settings > Cowork**.